# Administrator Q&A: turning on "Export and import between computers" in Claude for Government

**Where is the switch?**
It is in the Claude for Government admin portal, which you open in a web browser and not in Claude Desktop. Go to Settings, then Config, then Product availability. Open "Export and import between computers", turn the switch on, and select Save changes. The setting lets members export their Claude Desktop data as a zip file and import it on another computer.

**Which administrators can change it?**
A tenant administrator, who manages the agency's whole deployment, can set it for the entire tenant and can lock it. An organization owner can set it for their own organization. Both roles are able to apply it to a single directory group.

**Does IT have to deploy anything to devices afterward?**
No push is needed. Claude Desktop checks for changes when it launches and again while it is running.

**What changes for members?**
The visible difference is on the Import and export page in the member's Claude Desktop. As long as the setting is off, that page has no Export button. Once the setting is on, the Export button appears.

**Is there anything to know before saving?**
The exported zip file is not encrypted, and each member picks the location where it is saved.